**I assume that once Salesforce in Claude is connected, Claude can see the whole CRM and write to it on its own. Is that how it works?**

No. With Salesforce in Claude, Salesforce remains the system of record, and access follows the organization's existing permissions. Each seller signs in with their own Salesforce credentials, and Claude reads only what that seller's permissions allow. Writes are gated too: by default, Claude asks the seller to approve each proposed change before it is written. On the question of training, Anthropic states that on Team and Enterprise plans it does not train its models on customer data by default.